**Spawning helpers without blocking the lead**

A lead agent that starts helpers and keeps working needs a spawn call that does not wait for them. In the Claude Cookbook's async subagents pattern, written in Python on the Anthropic SDK and `asyncio`, the call comes back at once while the helpers proceed in the background, parallel to the lead. The lead must supply a shared `base_instruction` string and may add `per_subagent_instructions`, an array of strings with `maxItems` 10. This is the recipe's custom `create_subagents` tool, described to the model as follows:

```python
"name": "create_subagents",
"description": "Spawn helper subagents. Returns immediately — helpers run concurrently in the "
"background in parallel with you. Each gets base_instruction, optionally + "
"per_subagent_instructions[i].",
```